First-line responses to data subject access requests (DSARs), with escalation, fall to support or CS staff. Generating privacy impact assessments (PIAs) for launches belongs to product counsel. DSAR handling, PIA intake and vendor privacy review are the privacy program manager's workflows, while review of data processing agreements, PIA sign-off and regulatory gap analysis go to privacy counsel. These four roles make up the intended audience of `privacy-legal`, the Privacy Counsel Plugin in Anthropic's Claude for Legal repository.